Builders looking for a complete Claude skill to use as a template can clone a production-ready one and modify it. For creating PDF, DOCX, PPTX or XLSX files, Anthropic's skills guide points to Document Skills. For a range of workflow patterns, it points to Example Skills. For skills from Asana, Atlassian, Canva, Figma, Sentry, Zapier and other partners, the place to look is the Partner Skills Directory. Anthropic says these repositories stay up to date and include examples beyond those in the guide.